**Q: New to this. Which Claude API calls actually belong on my "move out of the sandbox" list?**

Two groups belong on it when your Claude Managed Agents (beta) code runs in a `limited` cloud sandbox. The first is every call made with another organization's key, meaning a key owned by an organization other than the one running the session. API keys from your trusted organizations are exempt, but a Claude Code routine token from a trusted organization still counts as another organization's key. The second group is every call that the Claude API documents as failing with a key from any organization, no matter who owns the key.

List a call even if it succeeds when you try it. Before December 14, 2026, the Claude API accepts many of the calls that fail from `limited` sandboxes.